**`gcp_service_account_key`**

`gcp_service_account_key` is the credential type for a Google Cloud service account in the Claude Tag API (beta, Claude Enterprise plan). It is set in `auth.type` when a credential is added to a bundle. Its fields are `key`, which holds the text of the JSON key file as a JSON string, `scope`, and an optional `subject`. In a curl body written as a shell heredoc, with your scope in an environment variable:

```bash
"auth": {
  "type": "gcp_service_account_key",
  "key": $(jq -Rs . key.json),
  "scope": "$GCP_SCOPE"
}
```